Schools reached social media too late, and students still lack a safe version of it; with AI, schools can be first and create one. This argument comes from Adam Webster of Caterham School, who described the social media case as one where "the horse was out of the gates by the time schools got to it." Since students will use AI tools regardless, he said, they will now have a resource for responsible AI use in RileyBot, the Claude-based assistant he designed.